An admin who wants to keep Claude Tag out of some Slack channels, or bring it into others, can work from how the channels are named instead of going channel by channel. Under **Claude's access > Channels**, open either the **Slack** page or a workspace's page, go to the **Advanced** tab, and find the **Channels** group. It holds a **Blocked channel patterns** list and an **Auto-join channels** table, which together are called **Channel name rules**.